Log files from a fleet of vending machines need parsing and cleanup, and the developer wants Claude to write and run the scripts. The open question is where those scripts should execute, given that the company's Claude API organization has zero data retention (ZDR).

The `bash` tool and the `text_editor` tool on `/v1/messages` fit. Both are client-side tools, which means they run in the developer's own environment. Each is eligible for ZDR (Legacy and EFS) and for HIPAA readiness.

The `code_execution` tool stands on different terms. It is eligible for neither ZDR nor HIPAA readiness, and its container data is retained for up to 30 days. To keep the log work within the ZDR arrangement, the developer gives Claude `bash` for running commands and `text_editor` for changing files.